A resourcing lead at a software agency has a client project falling behind, and she hesitates to move engineers onto it because newcomers usually slow down before they help. Anthropic's 2026 Agentic Coding Trends Report envisions an answer it calls dynamic "surge" staffing. Businesses, it says, will be able to surge engineers on demand onto tasks requiring deep codebase knowledge.

The idea rests on faster onboarding. According to the report, the time needed to get up to speed on a new codebase or project began to collapse from weeks to hours in 2025. With that shorter ramp-up, organizations can start staffing projects dynamically, bringing in specialists for specific challenges and shifting resources without the traditional productivity dip. Anthropic presents surge staffing as one manifestation it envisions of the 2026 shift, so she should read it as a forecast.